ACME is the made-up company used throughout anthropics/commerce-agents, the GitHub repository of Claude Commerce Agents, and it is the only company that appears there. The same holds for everything around it: each brand, each product and each person in the repository is fictional, so none of the names met while running the shopping agent or merchant agent examples refers to a real business or individual.